**Q: With three tabs open, how do I tell which one a call from Claude's browser use tool is meant for? Half the calls don't mention a tab.**

Look for `tab_id` in the call's `input`. In the `browser_toolset_20260801` toolset, every navigation, capture, pointer, keyboard, timing, page-reading, form, file, diagnostics, and scripting member accepts it as an optional parameter. If it's present, your executor (the code that runs Claude's calls against your browser) acts on that tab. If it's absent, the call belongs to the active tab, so a `screenshot` call with no `tab_id` captures the active tab's viewport.

The tab-management members follow other rules: `switch_tab` and `close_tab` require `tab_id`, while `new_tab` and `list_tabs` take no input at all.